# Worked example: reading the limit and spend after an approval

The response from the Claude API's beta Approve Spend Limit Increase Request endpoint includes two money-related objects. This excerpt uses sample values:

```json
{
  "spend_limit": {
    "amount": "50000",
    "auto_raise": {
      "expires_at": "2019-12-27T18:11:19.117Z",
      "reverts_to": {"amount": "50000", "type": "amount"},
      "spend_limit_increase_request_id": "spend_limit_increase_request_id"
    },
    "currency": "USD",
    "period": "daily",
    "scope": {"type": "user", "user_id": "user_01WxYzAbCdEfGhJkMnPqRsTu"},
    "type": "spend_limit"
  },
  "spend_summary": {
    "amount": "50000",
    "currency": "USD",
    "period": "daily",
    "period_to_date_spend": "12050.5"
  }
}
```

**What is configured?** The `spend_limit` object caps one user, identified in `scope`, at 50,000 cents, or $500.00, per day. The excerpt omits its `id`, `is_enabled`, `created_at` and `updated_at` fields.

**How much is used?** The `spend_summary` object is the member's effective-limit report row. Its `period_to_date_spend` of `"12050.5"` is 12,050.5 cents, or $120.505, because metered usage is not rounded to whole cents. Subtracting it from 50,000 leaves 37,949.5 cents. A reading of `"0"` can mean the figure is temporarily unavailable. The full object also contains `actor`, `auto_raise`, `scope`, `source` and `spend_limit_id`.

**Is a temporary raise attached?** A non-null `auto_raise` marks a raise set by automatic approval, possible only on a Claude Enterprise member's per-user limit. Its three fields are `expires_at`, `reverts_to` and `spend_limit_increase_request_id`. Anthropic reverts the limit some time after `expires_at`. Setting a different amount before the revert ends the raise for good and makes the field `null`, while setting the same amount leaves the raise in place.